# Lab: fill in the missing calls in three Java batch listings

Each task uses the Anthropic Java SDK to list Message Batches from the Claude API. The `client` variable is an `AnthropicClient`.

**Task 1.** Print at most 50 batches synchronously, with no hand-written paging loop.

*Solution.* The `autoPager()` method fetches additional pages on demand, and its result can become a Stream:

```java
BatchListPage page = client.messages().batches().list();
page.autoPager()
    .stream()
    .limit(50)
    .forEach(batch -> IO.println(batch));
```

To visit every batch, a for-each loop over `page.autoPager()` with `MessageBatch` items works as well.

**Task 2.** Name the two types met when the listing starts from `client.async()`.

*Solution.* `client.async().messages().batches().list()` yields a `CompletableFuture<BatchListPageAsync>`. Calling `autoPager()` on the page gives an `AsyncStreamResponse`, which hands over items through `subscribe`.

**Task 3.** Print every batch asynchronously and announce whether the listing finished or failed, using futures.

*Solution.*

```java
CompletableFuture<BatchListPageAsync> pageFuture = client.async().messages().batches().list();

pageFuture.thenAccept(page -> page.autoPager()
    .subscribe(batch -> {
        IO.println(batch);
    })
    .onCompleteFuture()
    .whenComplete((unused, error) -> {
        if (error != null) {
            IO.println("Something went wrong!");
            throw new RuntimeException(error);
        } else {
            IO.println("No more!");
        }
    }));
```

**Follow-up.** What changes when a handler object replaces the future chain? The argument to `subscribe` becomes a `new AsyncStreamResponse.Handler<>()` that implements `onNext(MessageBatch batch)` and `onComplete(Optional<Throwable> error)`. Because the error is an `Optional` there, the check is `error.isPresent()`, and `error.get()` retrieves the cause.

On JDK versions before 25, substitute `System.out.println` for `IO.println`.